**`BetaPluginInstallationPreference`**

`BetaPluginInstallationPreference` is a type in the Claude platform's beta organization Plugins API, the set of endpoints under `/v1/organizations/plugins`. It is defined as a choice among four strings:

```
BetaPluginInstallationPreference = "auto_install" or "available" or "not_available" or "required"
```

A value of this type is exactly one of those four. All are lowercase, and the two multi-word values use an underscore.